A coordinator at a community theatre keeps the season's rehearsal notes, prop lists and to-do items in a workspace that the whole company shares. She is tired of copying text out of it into Claude and pasting the answers back, and she wants Claude to work with that material where it lives.

Her company's workspace is in ActVox, and the Claude marketplace lists a plugin called ActVox for this purpose. It lets a user read and update a shared ActVox workspace from Claude, covering pages, tables, comments, files and assigned tasks. Access follows the permissions that the user grants when signing in, so what Claude can do in the theatre's workspace depends on what the coordinator allows at that step. She can begin from the plugin's listing at claude.com/marketplace/plugins/actvox, where the "Add to Claude" button opens in a new tab.